**Question from a Python developer:** For a Google service account in Claude Tag, I ran `json.load` on the key file and passed scopes as a Python list. Is that the expected shape?

**Answer:** Both fields should be strings. In a `gcp_service_account_key` credential, `key` is the text of the service account's JSON key file, unparsed, and it is required and secret. `scope` is required too: one OAuth scope, or several in the same string with spaces between them. With the Python SDK the `auth` value looks like this:

```python
from pathlib import Path

auth = {
    "type": "gcp_service_account_key",
    "key": Path("service-account-key.json").read_text(),
    "scope": "https://www.googleapis.com/auth/devstorage.read_only",
}
```

This applies to Bundle credentials in the beta Claude Tag API, for Claude Enterprise organizations only.